An error from Anthropic's Compliance API may quote a UUID such as `0d3b8f72-6c1e-4a59-b2de-7f4c9a1e5b60` even though the request used a `claude_file_...` ID. That UUID is the underlying identifier of the same file. The lookup failed because the file has been deleted or because no organization readable by the key holds that ID. Both generated-file endpoints and file endpoints report this as a 404 of type `not_found_error`, with a message that starts `File not found:`.